A continuous-improvement lead notices that several closed jobs on one part show almost identical run times and doubts anyone measured them. The claude-for-manufacturing plugin's consolidated dataset tests for this, because many ERPs close an operation by posting its standard instead of the time it took. The `actuals_confidence` column is either `recorded` or `probable_standard`, the second being the backflush check. Two tests run in code, and either one sets the flag:

1. Actual run hours divided by quantity matches the routing's run standard for that part and operation within 1%. Both are first put in the same unit, a conversion made only for this comparison, shown, and never written back to either tab.
2. Two or more work orders for the same part and operation agree on run hours per unit within about 1%. As the contract puts it, "Real shop time is not that tidy."